A newsroom developer built her own web search function for an agent and flattens every hit into one long string, which loses the structure of titles and links.

A `user.custom_tool_result` event, which a client sends to return a custom tool's result in Claude API Managed Agents sessions (beta), accepts richer output. Its optional `content` is an array of text blocks, image blocks (base64 data or URL), document blocks (base64 data, text or URL) or search result blocks. A `search_result` block holds one web search result, with `source` (the URL), `title`, a `content` array of `text` blocks, and `citations` with an `enabled` boolean:

```json
{
  "type": "search_result",
  "source": "https://example.com/council-vote",
  "title": "Council approves budget",
  "content": [{"type": "text", "text": "The vote passed on Tuesday."}],
  "citations": {"enabled": true}
}
```

The `source`, `title` and `text` values each have a minimum length of 1.